**Adding a client code in Zoom Phone: PATCH or PUT**

Which HTTP method adds a client code in Zoom Phone depends on the record type. For a call log, send PUT to `/phone/call_logs/{callLogId}/client_code`, the operation `addClientCodeToCallLog`. For a call history, send PATCH to `/phone/call_history/{callLogId}/client_code`, the operation `addClientCodeToCallHistory`. The Zoom plugin for Claude, found in Anthropic's knowledge-work-plugins repository, places this pair in the Call Logs tag of its Zoom Phone API reference.